Where can a map-tile startup run an agent that keeps fielding questions while a whole region re-renders? The founder is comparing hosting options and wants a count of the model choices in each place.

The fitting feature is async tools in Claude Managed Agents, under which tool calls run while the agent continues the conversation. Three platforms offer it through the Managed Agents API:

| Platform | Status | Models |
| --- | --- | --- |
| Claude Platform on AWS | Beta | 11 |
| Claude API | Beta | 14 |
| Claude Models on Google Cloud (Anthropic managed) | Beta | 14 |

The two 14-model lists are identical. AWS has three fewer because Claude Mythos 5.2, 5.1, and 5 aren't listed there. To use the feature, the founder sends the beta header `managed-agents-2026-04-01` and sets `async_tools` to `{"type": "enabled"}` when creating the session.